Unknown account UUIDs and duplicate rule names are checked for before ERP rules reach Tres Finance. The approved rule set is saved as `data/<org_name>/rules.json`, and each account UUID in it is compared with the organization's `chart_of_accounts.txt`, with missing ones flagged. User confirmation is required next. Each rule is then sent over the tres-finance MCP server with `mutation { upsertRule(rule: $ruleInput) { status } }`. This write, validate, confirm and apply sequence is Step 7, "Create Rules via MCP", of the `tres-erp-rule-suggestions` skill in the TRES Finance plugin for Claude Code.